**Lab exercise: repair the agent loop**

The pseudocode below is application logic for an agent loop on the Claude API. Its names belong to the application and to no SDK. The loop shows the model an elapsed-time clock and limits each task to `CAP` calls. Find two defects before reading on.

```text
for call in 1..CAP:
    overwrite the clock line in the first message with the current elapsed time
    response = send(history)
    if response is a final answer: return it
    append response and its tool results to history
return nothing
```

**Defect 1: the clock overwrites history.** Editing earlier content means the request no longer matches the cached prefix, the opening stretch of the prompt that prompt caching reuses. Add each reading after the newest user message and leave older readings exactly as they were sent. The preferred carrier is a new message, specifically a mid-conversation system message (one inserted partway through the conversation), provided the target model accepts one. If it does not, write the reading at the end of the newest user message.

**Defect 2: the cap arrives unannounced.** A call cap is a crude stop for a loop that never finishes. The code enforces it and the model cannot see it, so the task is simply cut off. On the turn before the cap, send a last-call message saying that the next call is the final one, so the model answers instead.

The last-call message can also travel as a new message. Its in-message form lands somewhere different from the clock's: at the end of each of that turn's tool results.

Before shipping either repair, read the migration guidance for the target model. Some models treat harness text inside or straight after a tool result as a possible prompt injection.